Only the list presented to the router closes the old route to the `diagnostics` subagent on the v1 branch of the support-desk example. Dispatch code for that route remains and would still run it on request, and the person decided not to alter the branch after scoring. The router could no longer see the route at scoring time, because one change had dropped `diagnostics` from its prompt and from the `delegate` list together. The README of the as-tool example run in anthropics/single-agent-loop-kit records this limit.